Release notes generated through the Claude API should share one layout and one voice from week to week. A dependable route to that is to show the model some good release notes inside the prompt, ideally 3–5 carefully made ones. For current Claude models (including Claude 4.6 and later models and Claude Haiku 4.5), such samples guide the structure, tone and format of the reply and make results more accurate and more consistent. The method is named few-shot or multishot prompting.